Two labels have to travel with every Claude API request that a ski resort's snow-report tool makes from the terminal: the team's name and the environment. The developer uses the `ant` CLI and wants both on one command.

The `ANTHROPIC_CUSTOM_HEADERS` environment variable adds HTTP headers to the CLI's API requests. Write each header as `Name: value`, one per line:

```bash
ANTHROPIC_CUSTOM_HEADERS="X-Team: docs
X-Environment: staging" ant models list
```

The variable needs the latest version of `ant`. The example sets it in front of the command rather than exporting it, and the difference matters. Once it is exported, other programs in the same terminal that read it send those headers too, including Claude Code and programs that use the SDK. On Claude Models on Google Cloud (Anthropic managed), the CLI ignores the variable.